The Airwallex plugin for Claude lists four account and currency lookup tools, named for account balances, account details, balance history and an FX (foreign exchange) rate. Its Claude marketplace page also shows two billing listing tools, one for coupons and one for customers:

```
get_account_balances
get_account_details
list_balance_history
get_fx_rate
list_billing_coupons
list_billing_customers
```